Installing the latest SDK version, configuring environment files and producing working examples are setup steps that a developer can hand off when beginning a Claude Agent SDK application. The Agent SDK Dev plugin on the Claude marketplace performs all three while guiding the user through setup. The SDK installation is automatic, and the examples are fitted to the use case the user has in mind. These steps belong to the plugin's interactive project creation command:

```
/new-sdk-app
```